Two months ago, a researcher working on model oversight asked Anthropic for free API credits. She has received neither credits nor a message, and she wants to learn which part of her proposal fell short.

She shouldn't expect that feedback. Anthropic's External Researcher Access Program, which funds high-priority AI safety and alignment research with API credits, receives a very large number of applications, sometimes thousands in a single week. For that reason Anthropic does not respond individually to submissions that it doesn't approve. It also reserves the right to reject a submission for any reason, and it can't give each applicant an explanation.

Anthropic does say that it carefully reviews all entries, which it evaluates on the first Monday of each month. If her work can't wait, she can purchase API credits and continue.